`include_archived` is an optional boolean query parameter of the List Project Tag Values endpoint in the Claude Admin API. It decides whether archived values appear among a project tag key's listed values. The default is `false`, which leaves archived values out. Setting it to `true` brings them in:

```
GET /v1/organizations/apps/project_tag_keys/{project_tag_key_id}/values?include_archived=true
```

The endpoint is in the Admin API for project tags, a beta for eligible Claude Enterprise organizations.